Allowlists and denylists are two ways to write an `mcp_toolset` in the Claude Messages API's beta MCP connector, and they begin from opposite states of the Model Context Protocol (MCP) server's tools. An allowlist turns the default off and enables chosen tools in `configs`:

```json
{"type": "mcp_toolset", "mcp_server_name": "google-calendar-mcp", "default_config": {"enabled": false}, "configs": {"create_event": {"enabled": true}}}
```

A denylist needs no `default_config`, because tools are enabled by default, and it disables the unwanted ones in `configs`:

```json
{"type": "mcp_toolset", "mcp_server_name": "google-calendar-mcp", "configs": {"delete_all_events": {"enabled": false}}}
```